Three students finish early while a sixth-grade teacher is busy with a small group. Her plan mentions a task for early finishers, but it was never printed anywhere the students can see, so they sit and wait.

The math reference of Anthropic's `k12-lesson-differentiation` skill calls this task the anchor activity and treats her situation as a failure. Under rule R5, the anchor activity is a standard-aligned task for early finishers, not busywork. Claude is told to write it student-facing in the field `shared.anchor_activity` and to print it on every worksheet, so it appears on all three tiers (below, at and above) as well as in the teacher plan. An anchor activity that exists only as a description in the plan does not meet the rule.